**Delete the node or cut the power first?**

Node deletion comes second. When a sandbox pod of self-hosted Claude Managed Agents remains `Terminating` after its processes were killed, its code can still run, and you may not be able to wait. The remaining measure ends the other pods on the node as well, lets their commands possibly run again, and holds up all of that node's sessions until a repair or deletion. That measure is powering off the node's machine, with the node deleted only afterward.